**Allowed values for `inferenceFoundryBaseUrl`**

`inferenceFoundryBaseUrl`, the Claude Desktop on 3P key that points Microsoft Foundry traffic at your own gateway, accepts the same value as Claude Code's `ANTHROPIC_FOUNDRY_BASE_URL`. One URL can therefore fill both settings. It must use `https`, with one exception: a value from an MDM profile or the local configuration file may use `http` when the proxy listens on the device's own loopback address. A bootstrap server response cannot deliver a loopback value.